**Dropping stored credentials for an MCP server**

Automatic token refresh, scoped permissions, better security and no credentials to manage are the gains that plugin-dev's authentication reference attributes to one change in a Claude Code plugin's MCP (Model Context Protocol) configuration. The developer deletes the header `"Authorization": "Basic ${BASE64_CREDENTIALS}"` and keeps only a server type and an address:

```json
{
  "type": "sse",
  "url": "https://mcp.example.com/sse"
}
```

That change is the migration from Basic Auth to OAuth.